**Comparing four tool groups in the Anrok plugin for Claude**

The Anrok plugin, which lets Claude read and update Anrok tax data, exposes its functions as named tools. Sorting those names by subject and by opening verb shows that some groups mix lookups with changes while others contain only `get_` and `list_` tools.

| Group | `get_` and `list_` tools | Tools with other verbs |
|---|---|---|
| Transactions | `get_transaction`, `get_transaction_summary` | `create_or_update_transaction`, `estimate_transaction_tax` |
| Certificates | `get_certificate`, `list_certificates` | `create_certificate`, `create_certificate_request`, `archive_certificate` |
| Filings | `list_filings`, `get_filing_summary`, `list_filing_remittances`, `list_filing_transaction_ids` | none |
| Nexus, jurisdictions, currency | `get_nexus_status`, `list_jurisdictions`, `get_currency_conversion_rates` | none |

Transactions and filings each have four tools, but the mix differs. Half of the transaction tools use a verb other than get or list, whereas all four filing tools are `get_` or `list_` tools. Both groups include a summary tool: `get_transaction_summary` for transactions and `get_filing_summary` for filings. The name `list_filing_transaction_ids` joins the two subjects.

Certificates form the largest of these four groups, with five tools, and three of the five are named for creating or archiving something.

The last row gathers three tools that each stand alone on their subject. The Anrok plugin has one tool named for nexus status, one for jurisdictions and one for currency conversion rates.